**Q: In the Zoom plugin's High-Volume Meeting Platform use case, the webhooks skill is the main one, right? The whole thing seems event-driven.**

No, the primary skill is rest-api. The Zoom plugin, a partner-built Claude plugin in Anthropic's knowledge-work-plugins repository, assigns the webhooks skill to events, a supporting role. The oauth skill covers auth and the token broker, the component that refreshes tokens. Each of the three skills is linked through its `SKILL.md` file, for example `../../rest-api/SKILL.md`. For deep implementation detail, the use case points to a reference file, `distributed-meeting-fallback-architecture.md`, linked as `../references/distributed-meeting-fallback-architecture.md`.